**I'm sketching an agent that writes long files through a tool call, and I'd like to show the file as it appears. Which of Claude's APIs should the design be built on?**

Build on the Messages API. The capability you're describing is fine-grained tool streaming, which skips server-side buffering and JSON validation so the first fragment of a large parameter arrives sooner. The Messages API is the only API listed as supporting it, and its status there is Available for all models. Enable streaming on the request and set `eager_input_streaming` to `true` on your file-writing tool. The input then arrives as `input_json_delta` events, each with a `partial_json` string. Plan for broken input: the accumulated JSON can be invalid, and a `max_tokens` stop can cut a parameter off midway.